**I can switch Claude's memory off myself, right? And where would I go to see what's in it?**

That's right, you can turn it off. The controls for Claude's memory are in Settings > Your Claude, and they give you three options. You can review what Claude has remembered, edit it, or turn memory off altogether. Anthropic changed Claude's memory from one daily summary to separate entries filed under categories, so the material you review there is organized as individual entries sorted by category.